RIA Sign is a Claude marketplace plugin for electronic document signing via WhatsApp. According to its listing, the signatures it collects follow Brazilian law, and the listing names two instruments: Lei 14.063/2020 and MP 2.200-2/2001. The listing states that these signatures are made at the simple or advanced level.